**Worked example: piloting a Claude connector with one team**

Priya administers a Claude organization on the Enterprise plan. She wants to use Enterprise-managed auth, available on Team and Enterprise plans, so that nobody has to authenticate a new connector on their own. Under this model she authorizes the connector once, and members inherit access automatically when they first log in. Before a full rollout, she wants only the support team to try it.

The support team already has a custom role named Support. While setting up Managed authorization for the connector, Priya reaches the Roles step and sees two kinds of choices. One option, "User, Admin, Owner, Primary owner", covers the four built-in roles together as a group. Each custom role can be selected individually.

She checks Support and leaves the built-in option unchecked. As a result, members on the User, Admin, Owner or Primary Owner role do not get the connector. Checking the built-in option would have included all four of those roles at once, because they are not selected separately.

After saving, she opens the connector's Configuration tab to confirm. Applied roles, the list of roles that connect through managed authorization, shows Support. Scopes shows the permissions that were granted.

Once the support team reports that the connector works well, Priya expands the pilot from the same tab by clicking "Edit" next to Applied roles. She can add more custom roles to widen it gradually, or add "User, Admin, Owner, Primary owner" to bring in members on the built-in roles. She adds the Sales custom role first and saves the built-in group for later.